# Design note: dividing guidance between REVIEW.md and an included skill

Claude Code's Code Review service takes review-only instructions from `REVIEW.md` at the repository root. That file can pull in a skill, guidance kept in a `SKILL.md` file, with a line such as `@.claude/skills/api-review/SKILL.md`. The two files aren't interchangeable.

## What stays in REVIEW.md

Instructions that reduce what a review reports depend on where the file lives. Keep `REVIEW.md` on the default branch and protect that branch. A review that reads the copy from a protected default branch honors root-file instructions that cap nit comments, that exclude paths, files, or classes of issue, or that lower a finding's severity.

Exclusions and Nit caps have a placement rule as well. They go in `REVIEW.md` or in a file beside it, because Code Review won't treat an included skill's text as grounds for either.

## What changes inside the skill

Skill text doesn't reach a review character for character:

| Written in `SKILL.md` | Read by the review |
| :- | :- |
| backtick | ˋ |
| `items[0]` | items(0) |
| `List<String>` | List< String> |
| pipe character | ¦ |
| `@alice` | @ alice |

A full sentence shows several changes together:

```text
In SKILL.md:       Run `ps | grep api` and ask @alice.
The review reads:  Run ˋps ¦ grep apiˋ and ask @ alice.
```

A rule whose meaning rests on one of these characters needs a plain-language statement next to the sample. For the command above, that could be "pipe the output of ps into grep and search for api."